When someone says "try different wall thicknesses" or "run a parameter sweep," they are asking for versions of an existing CAD model with changed parameters. The same holds for "generate variants," "vary this and see what happens," and "explore the design space." In the Claude for Manufacturing plugin, these phrases are the stated cues for design-space-explore, the skill that generates such variants in Autodesk Fusion.